A student writing a dissertation on why teachers leave the profession is reading how AI companies describe the problem. He wants to know what outside evidence Anthropic relied on when it wrote about a marking tool for UK schools.

Anthropic's case study of Dolly, a company that uses Claude to grade assignments and prepare reports for UK teachers, cited the National Foundation for Education Research. The finding attributed to that body was that workload pressures had pushed UK teacher supply to a critical state.

The case study used the finding to frame the problem Dolly set out to solve. It described educators routinely carrying home stacks of papers to grade and giving up evenings and weekends to administrative tasks. For his citation, the student should record the claim as the foundation's finding, as cited in Anthropic's Dolly case study.